**Q: A colleague told me the Zscaler plugin for Claude only handles ZIA and ZPA. We also use Zscaler's analytics and attack surface tools, so is it no good for those?**

Your colleague's list is too short. The Zscaler plugin in the Claude marketplace names six Zscaler products that it covers:

- ZPA, for private access
- ZIA, for internet access
- ZDX, for digital experience
- ZCC, the client connector
- EASM, for attack surface
- Z-Insights, for analytics

The two areas you mention correspond to Z-Insights and EASM, and both appear on that list. For EASM, the plugin includes a dedicated skill called `easm-review-attack-surface`, which reviews an organization's external attack surface.